**Q: I put `repo:acme-corp/` in `subject_prefix` on my Anthropic federation rule. Tokens whose subject starts with that don't match. It's literally called prefix!**

The name is misleading. In a Workload Identity Federation rule, `subject_prefix` does an exact match against the JWT's `sub` claim unless the value ends in `*`. As written, your rule accepts only a `sub` equal to `repo:acme-corp/`.

Add the trailing asterisk to get prefix behavior:

```text
repo:acme-corp/*
```

Now `sub` must start with the characters before the `*`, here `repo:acme-corp/`. The comparison is also case-sensitive, so a subject beginning `repo:Acme-Corp/` won't match that value. Copy the capitalization from a decoded token when you write the matcher.